A sales manager drafts proposals on his office desktop, then opens Word on his travel laptop and finds none of yesterday's AI conversations. The skill he uploaded last week is missing too, and he suspects a fault.

This is how Claude for M365 works. The add-in stores chat history, uploaded skills, connector registrations, and sign-in credentials in browser storage on each device, and nothing syncs between devices or browsers. Anthropic does not back up this data either, so there is no Anthropic copy from which to restore it onto the laptop.

One exception helps him: a skill that a user saves to their Claude account does sync. If he wants the proposal skill on both machines, he saves it to his Claude account. His conversations, connector registrations, and credentials remain separate on each device.